**Q: Minimum files for a Claude skill?**

One: `SKILL.md`. According to the skill-creator guide in Anthropic's plugin-dev plugin, that file must contain YAML frontmatter with a required `name` and a required `description`, plus required Markdown instructions. Everything else counts as optional bundled resources, placed in three directories:

```
skill-name/
├── SKILL.md (required)
│   ├── YAML frontmatter metadata (required)
│   │   ├── name: (required)
│   │   └── description: (required)
│   └── Markdown instructions (required)
└── Bundled Resources (optional)
    ├── scripts/
    ├── references/
    └── assets/
```

`scripts/` holds executable code, `references/` holds documentation intended to be loaded into context as needed, and `assets/` holds files used in output. A skill that has none of these directories still fits the guide's required structure.